To learn whether an HTTPS server needs a change before Claude Desktop's commands in chats and tasks stop connecting to servers with only older encryption, an administrator of Claude for Government or Claude Desktop on third-party (3P) tests it from the users' network, repeating the test after every fix. This version includes a proxy, placed directly after `s_client`; omit that option when users connect without one:

```bash
openssl s_client -proxy proxy.example.com:8080 -connect git.example.com:443 \
  -cipher ECDHE+AESGCM -groups P-256:P-384:P-521 \
  </dev/null 2>&1 | grep -E 'Cipher is|sigalg'
```

Replace the host and port with real values. The tool is `openssl s_client`, from OpenSSL 3 or later, in Bash.